For an agent to stay free while a tool runs, something else has to wait for the result. Claude Managed Agents solves this, in sessions with the beta async tools feature, by taking away the agent's direct access to its tools. The agent instead writes short code that Anthropic's servers execute. Results go back to whichever piece of code made the call, and the agent sees only the output that this code gives. These pieces of code are called scripts.